# The `claude auto-mode` subcommands

Claude Code's auto mode relies on a classifier that decides which tool calls to block, guided by four lists: `environment`, `allow`, `soft_deny`, and `hard_deny`. Four shell subcommands let you inspect, validate, and reset this configuration.

```bash
claude auto-mode defaults
claude auto-mode config
claude auto-mode critique
claude auto-mode reset
```

**`defaults`** prints the rules that ship inside Claude Code. To see one rule's complete wording without `jq`, add `--label` and the beginning of the label, as in `claude auto-mode defaults --label 'Git Destructive'`. The match is by prefix and ignores case, and a section containing no match appears as an empty list. One limit applies: while `/status` in auto mode shows `Auto mode server` as `Enabled`, the server's built-in rules can differ from what is printed, and none of these subcommands displays them.

**`config`** prints the same four lists after your settings are applied, falling back to defaults for anything you haven't set. Both `defaults` and `config` emit a single JSON object in which every rule is a prose string.

**`critique`** asks for AI feedback on the entries you wrote yourself in any of the four lists. It points out entries that are ambiguous, that are redundant, or that are likely to produce false positives.

**`reset`** returns you to the built-in defaults by removing the `autoMode` section from `~/.claude/settings.json`. It first summarizes the removal and prompts `Reset auto mode configuration to defaults?`, unless you pass `--yes`. Because only that user file changes, `autoMode` rules from managed settings or the `--settings` flag continue to apply.